**Worked example: reading one Cowork telemetry update in the Claude Compliance API**

Suppose that `GET /v1/compliance/activities` returns the activity below. The `actor` and the identifying fields are trimmed for space.

```json
{
  "type": "org_cowork_otlp_settings_updated",
  "previous_otlp_endpoint": "https://collector.example.com:4318",
  "new_otlp_endpoint": "https://collector.example.com:4318",
  "previous_otlp_protocol": null,
  "new_otlp_protocol": null,
  "previous_otlp_resource_attributes": null,
  "new_otlp_resource_attributes": null,
  "previous_otlp_content_capture": null,
  "new_otlp_content_capture": [],
  "otlp_headers_change": "set"
}
```

The type, whose object is `OrgCoworkOtlpSettingsUpdated`, says that the organization's Cowork OpenTelemetry monitoring export settings were updated. Four settings appear as optional `previous_otlp_*` and `new_otlp_*` pairs, and headers are reported through `otlp_headers_change`.

The two endpoint strings match, yet the endpoint may still have changed. Only scheme, host and port are recorded, so an edit to the path, query string, user name or password leaves no visible difference.

Protocol and resource attributes are null on both sides. Null has two possible causes, an unset setting or one that the update did not modify, and the value does not say which applies. It would be wrong to report that the organization has no export protocol configured.

Content capture is recorded as a sorted list of category names. The new value `[]` states that capture is now explicitly turned off, which differs from null. The previous value of null gives no earlier list of categories.

Finally, `"set"` shows that a non-empty headers value was submitted, possibly the same one as before, because resubmissions are recorded as `"set"` too. The other possible values are `"cleared"`, `"unspecified"` and null. Header values are never included in the activity.